A graduate student forwards an error to his department's system administrator. He has no `sudo` rights on the lab's Linux machine, and `claude-science serve` stops with:

```
Sandbox unavailable: bwrap cannot create unprivileged user namespaces
```

The Claude Science desktop app prints this when the kernel or an AppArmor profile blocks its sandbox from creating user namespaces. The administrator should read past the first line, because the rest of the message names the settings to check on Ubuntu, Debian and other distributions. Changing those settings takes administrator (`sudo`) access, so the student can't make the change from his own account. The app in question is the old standalone one, which has closed. Access ended on December 16, 2026 (January 8, 2027 for Enterprise), and Claude Science is now in Claude.